**Search tools and retrieval tools in the DeepIP connector: a comparison**

The DeepIP connector for Claude, which works with patent and IP-legal sources, lists seventeen tools. Sorted by name, they fall into two groups: seven search tools and ten retrieval and lookup tools.

| Search tools (7) | Retrieval and lookup tools (10) |
|---|---|
| `searchAssignees` | `getChunk` |
| `searchCaseLaw` | `getDocumentMetadata` |
| `searchGermanCaseLaw` | `getFileHistory` |
| `searchNpl` | `getFileHistoryDocument` |
| `searchPtabDecisions` | `getGermanCaseLaw` |
| `searchStandards` | `getPatentDetails` |
| `standaloneSearch` | `getPriorArt` |
| | `getPriorArtDocument` |
| | `getPtabDecision` |
| | `lookupDocumentsByNumber` |

Each group has one name that breaks the pattern. Six of the search tools begin with `search`, while `standaloneSearch` puts the word at the end. Nine of the retrieval tools begin with `get`, and the tenth is `lookupDocumentsByNumber`. Some subjects appear on both sides: `searchGermanCaseLaw` shares its subject with `getGermanCaseLaw`, and the plural `searchPtabDecisions` shares its subject with the singular `getPtabDecision`.

What the two groups have in common is that they only read. DeepIP's listing in the Claude marketplace describes every tool on the connector as read-only retrieval. Its detailed description adds that three functions are not available on this connector: claim-chart analysis, context creation and document import. The listing's opening summary nonetheless mentions running DeepIP claim-chart workflows for signed-in users, so the two passages differ on claim charts. None of the seventeen tool names refers to claim charts.